`cacheControl`, the prompt cache marker of the Anthropic PHP SDK, can be placed by hand or automatically. Written as a key on a block, it marks that specific block. Passed as a named argument of `$client->messages->create(...)`, it is applied to the last cacheable block of the request, and the developer does not pick a block.

```php
// By hand, on one block
system: [
    ['type' => 'text', 'text' => $longSystemPrompt, 'cacheControl' => ['type' => 'ephemeral']],
],

// Automatic, as a top-level argument
cacheControl: ['type' => 'ephemeral'],
```